**The `data` array of List Memories**

`data` is the response field of List Memories, the beta Claude API endpoint `GET /v1/memory_stores/{memory_store_id}/memories`, that carries one page of results. Its elements have the type `BetaManagedAgentsMemoryListItem`. Each is a `memory` object, meaning a text document at a path in the store, or, when the request set `depth`, possibly a `memory_prefix` rollup marker that stands for a directory. The items arrive in a stable order defined by the server.